Ashu Singhal, co-founder of the biotech R&D platform Benchling, described the company's model testing in Anthropic's case study: "When we tested various models on complex scientific documents, Claude 3.7 Sonnet could understand and extract data from complicated file formats. It handled complex transformations that other models simply couldn't." The statement is Singhal's account of tests that Benchling ran itself.